`thinking_delta` and `text_delta` are the two delta types to handle when streaming thinking summaries from the Claude API. A delta is a piece of a content block. A `thinking_delta` holds summary text in `delta.thinking`, while a `text_delta` holds answer text in `delta.text`. Both are wrapped in the same event type, `content_block_delta`, so the event type alone does not distinguish them. In the Anthropic Python SDK, code checks `event.delta.type`:

```python
for event in stream:
    if event.type == "content_block_delta":
        delta = event.delta
        if delta.type == "thinking_delta":
            print(delta.thinking, end="", flush=True)
        elif delta.type == "text_delta":
            print(delta.text, end="", flush=True)
```